**Q: Where do I start a 3D design in Claude? I can't spot a button.**

Claude 3D Builds, in beta on Pro, Max, and Ultra plans, has two starting points. The first is a chat, where you ask Claude to use 3D Builds and describe the object:

"Use 3D Builds to design a headphone hook that clips onto a 25 mm desk. I'll print it in PLA."

The second is the sidebar, on the web or in Claude Desktop. Hover over Your library or Artifacts, click "+," and pick "3D Builds." If it isn't in the first list, look under "More." After that, describe what you want to make.